**Q: I'd like to try the Rust MCP tutorial client against a fake server on my laptop. I assume the Anthropic URL is hard-coded and I have to edit the code?**

No edit is needed. The Rust client in the Model Context Protocol (MCP) "Build an MCP client" tutorial checks an environment variable, `ANTHROPIC_BASE_URL`, which overrides the Anthropic API endpoint. Set it to the address of your local stand-in and requests go there in place of the real API. The lookup lives in the `request_model` method:

```rust
let base_url =
    std::env::var("ANTHROPIC_BASE_URL").unwrap_or_else(|_| ANTHROPIC_API_BASE.to_string());
```

When the variable is not set, the client falls back to its `ANTHROPIC_API_BASE` constant. The method trims trailing slashes from the base URL and appends `/v1/messages`, so your stand-in has to answer POST requests on that path.